**Q: Once a Managed Agents session in Deal Desk is running, do I have to wait for it to finish before I can change direction?**

You don't. The Deal Desk starter README lists two stretch ideas for controlling a run in progress. The first is mid-run steering: send a follow-up `user.message` while the agent is still running and watch it incorporate the new instruction. The second is pause and resume: according to the README, `sessions.events.send()` accepts `session.pause` and `session.resume` events. These are suggested extensions for participants who have finished the workshop's seven TODOs or want more to try, and they are not among the required route handlers.